**Use this workspace exclusively for one of your customers** is one of the selections that an Organization Admin makes after following **Create workspace** on the Workspaces page of the Claude Console. For a customer who holds their own bucket, the admin also selects **Enterprise Frontier Safeguards** (EFS), picks that customer's bucket for both storage settings, and adds the customer's key if there is one. The result is a Claude Platform workspace linked to that customer. Two choices are final: the workspace's customer can't be changed or removed, and an attached key stays attached permanently.